**Q: A coworker says fine-grained tool streaming is "broken" on Claude Models on Google Cloud (Anthropic managed) because one request came back 400. Do we have to change platforms?**

No. Fine-grained tool streaming is listed as supported on Claude Models on Google Cloud (Anthropic managed), the platform that Anthropic operates. The one caveat concerns the `eager_input_streaming` field: if a request that includes it returns a 400, leave the field off.

So check whether your coworker's failing request carried `eager_input_streaming`. If it did, delete that field and send the request again. Messages, streaming and tool use follow first-party Claude API availability on this platform, so they remain available to you without the field.